**Decision guide: getting Claude Fable 5 or Claude Mythos 5**

Which of these two Anthropic models a team can use depends on whether it takes part in Project Glasswing and on how it reaches Claude. The availability below reflects the state at the time Anthropic announced the models.

**Is the team a Project Glasswing participant?**
Claude Mythos 5, with model ID `claude-mythos-5`, goes to participants in that project. Underneath, it is the same model as Claude Fable 5, with safeguards lifted in specific areas.

**Is the team a general customer?**
The model to look at is Claude Fable 5, with model ID `claude-fable-5`. It belongs to the Mythos class, and Anthropic says that it made the model safe for general use. Claude Fable 5 runs safety classifiers. On announcing it, Anthropic said that Claude Fable 5 was the most capable model the company had opened to all customers.

**How does the team reach Claude?**
The route determined how soon Claude Fable 5 could be used:

- **Claude API:** The model was fully available at announcement.
- **Consumption-based Enterprise plan:** The model was also fully available at announcement.
- **Subscription plan:** Access was to arrive in stages, on a schedule given in Anthropic's announcement.

As an illustration, a company that builds on the Claude API and has no part in Project Glasswing could have started with `claude-fable-5` right away. A person on a subscription plan would have needed to check the staged schedule to learn when Claude Fable 5 would reach that plan.